**Webhooks wake my self-hosted Managed Agents worker. How do I check that they're genuine?**

Set `ANTHROPIC_WEBHOOK_SIGNING_KEY`, whose value has the form `whsec_...`. It is the credential for webhook signature verification in Claude Managed Agents self-hosted sandboxes, and it applies when you use webhook-driven wake.

You don't have to read the variable and hand it over yourself: the SDK picks it up from the environment automatically for `client.beta.webhooks.unwrap()`. Make sure it is set in the process that makes that call.

This signing key is separate from `ANTHROPIC_ENVIRONMENT_KEY` (`sk-ant-oat01-...`), which authenticates the worker to one environment's work queue. The prefixes tell them apart: `whsec_` is for webhooks.